When an agency deploys Claude for Government, its people, seats, and settings are grouped into units called organizations, and all of those organizations belong to a single top-level container called the tenant. Someone who runs just one of these groups holds the role of owner and manages that organization. Someone who looks after the whole agency deployment is a tenant administrator.